A plugin author building a code review helper for Claude Code wants to know at which points her work may meet the organization's built-in guard on a client's managed machines.

That guard is `sec-default`, a mod seated outermost whose hooks module attaches functions to engine events. It hooks a wide set of them, including:

- Settings and classic hooks: `settings.*`, `classic.*`
- Prompt events: `prompt.section`, `prompt.context`, `prompt.attachment`, `prompt.compose`, `prompt.submit`
- Tool events: `tool.describe`, `tool.offer`, `tool.register`, `tool.list`, `tool.call`, `tool.run`, `tool.check`, `tool.judge`
- Agent events: `agent.offer`, `agent.spawn`, `agent.report`, `agent.call`
- Files, processes and environment: `fs.write`, `fs.stat`, `fs.list`, `process.run`, `process.spawn`, `env.get`, `env.set`
- Version control: `vcs.detect`, `vcs.diff`, `vcs.isolate`, `vcs.list`, `vcs.status`, `vcs.release`
- Others: `wasm.compile`, `telemetry.log`, `plugin.register`

Outside a stop, when a required mod has stopped running, it has three moves: continue past the user tier where personally installed plugins sit, refuse a user-tier caller or module, or pass the event on.